**Q: My MCP client and a server successfully negotiated the same Beta extension identifier. That means the data format matches and I can skip validation, yes?**

No. A matching identifier does not prove a matching format. SEP-3392 (Extension Lifecycle, created 2026-09-25) lets Experimental and Beta extensions of the Model Context Protocol make breaking changes while keeping one identifier. It warns that two implementations built against different revisions can negotiate the extension successfully and then misparse each other's data. Implementations MUST validate extension data, a requirement that comes from SEP-2133 and still holds. Where the extension has a `revision` setting, a peer can also use it to refuse a revision that it does not know, but validation remains mandatory.